A grant writer notices that Claude, while drafting a budget section, refers to wording from the narrative section written in a separate thread. She had heard that IT switched off reading across sessions and reports it as a fault.

Her organization runs Claude Desktop on third-party (3P) with `mcp__session_info__conversation_search` listed in `disabledBuiltinTools`, and what she saw is expected. That name is the option that keeps project chats, in which Claude starts a thread (a task of the project) for each piece of work. With it listed, Claude can still read a project's threads in the project chat. In Claude Desktop 20.12914.0 or later, Claude working in a thread can also read that thread's project chat and the chat's other threads. Her budget thread and narrative thread belong to the same project chat, so one can draw on the other.